A developer working with Zoom Virtual Agent might be embedding a campaign or chat on the web, wrapping it in an Android WebView, wrapping it in an iOS WKWebView, or syncing a knowledge base with custom API ingestion. Background reference for all four of these areas is gathered in one skill of the Zoom plugin, a partner-built Claude plugin in Anthropic's anthropics/knowledge-work-plugins repository. That skill is called `build-zoom-virtual-agent`.